`next_page_token` can loop over the same records in Zoom Contact Center historical analytics endpoints, a common Developer Forum ask. The Zoom plugin's Contact Center reference advises keeping all filter params stable while paging and using the token exactly as returned, without mutating sort or filter inputs mid-stream. It also advises adding duplicate-page detection and stop conditions in client code.